**Q: We fire a duplicate request when the first one is slow, and our client retries too. Any trouble combining that with message threads on the Claude API?**

Yes, both are a problem. A message thread lets each call after a conversation's first send only its new messages, and it clashes with any technique that sends one call twice. Your duplicate is a hedged request, and it falls in that group, as does a client retry.

Check both behaviors against the thread's field rules and unsupported features before you combine them. When you time the threaded version, count retries and failed continues (later calls that couldn't go on from the thread) in the time to first token, so their cost shows up in the comparison.